Two percentages for Claude Opus 5.5 at `medium` effort, 59.6% and 54.6%, puzzle a developer who is choosing a model for a real-estate investor's city-report generator. Both come from Anthropic's November 3, 2026 runs on a 50-task subset of DeepResearch Bench II, a research-agent benchmark, and they differ in which tasks count.

The first covers the 44 tasks that every setting answered and that the judge, Claude Opus 4.6, fully graded. It compares report quality on common ground. The second covers all 50 tasks. On that basis a refused or stopped attempt is scored 0, and one answered attempt that the judge did not fully grade keeps its partial score.

In his comparison table he gives each basis its own column and never sets a 44-task figure for one model beside a 50-task figure for another.